Step 4, "Normalize", of the `/tabular-review` skill in the corporate-legal plugin (GitHub repository anthropics/claude-for-legal) begins once the fan-out is finished. The fan-out is the stage in which one sub-agent per document fills in that document's row of the review table. The skill then instructs Claude to read the whole table column by column. According to the skill, this pass catches the failure mode of every tabular review tool, which it identifies as the same clause being interpreted inconsistently across documents.